**How to Post to Zoom Team Chat as a User**

Zoom's Team Chat API sends messages under the identity of an authenticated user, so they look in Team Chat as if that user had sent them by hand. The API Selection Guide in the Zoom Plugin (knowledge-work-plugins repository) recommends it for simple text sent programmatically, for script and CI/CD notifications, and for automated messages that should come from a specific person, as long as buttons and forms are not required.

Authentication follows the OAuth authorization_code flow. The user has to log in and give consent, and the resulting token covers that user's data only. Zoom's other option, the Chatbot API, differs on each point: it uses client_credentials, needs no login, and issues a token for bot actions only.

1. Send the user to Zoom's consent page at `https://zoom.us/oauth/authorize`, with `response_type=code`, the client ID and the redirect URI.
2. Trade the auth code that comes back for an access token.
3. Call the messages endpoint with that token in an `Authorization: Bearer` header.

```javascript
const authUrl = `https://zoom.us/oauth/authorize?response_type=code&client_id=${CLIENT_ID}&redirect_uri=${REDIRECT_URI}`;

const tokens = await exchangeCodeForToken(code);

fetch('https://api.zoom.us/v2/chat/users/me/messages', {
  headers: { 'Authorization': `Bearer ${tokens.access_token}` }
});
```

The final `fetch` above illustrates only the authorization header. Sending a message is a `POST` to `https://api.zoom.us/v2/chat/users/me/messages`. The scopes involved are `chat_message:write` and `chat_channel:read`, and the message itself is plain text or markdown.